**Can the root cause step in claude-for-manufacturing shrink or tidy up the suspect quantity when traceability is patchy?**

It can't. The NCR (nonconformance report) contract in the claude-for-manufacturing plugin, part of anthropics/claude-plugins-official, sets two rules for the `root-cause-capa` skill that protect the scope of suspect parts.

With `traceability_complete` false, the skill carries the widened scope forward together with its reasoning and never re-narrows it.

With `qty_suspect_is_minimum` true, the suspect quantity is a lower bound, and the skill prints the scope as "at least N" everywhere it appears. That includes the 8D problem-solving report and the customer pack. Both cases count as degrading: the skill keeps working, with these limits attached to its output.